**What actually leaves my machine when I run ultrareview in Claude Code?**

That depends on whether you review a branch or a pull request.

For a branch review, such as plain `/code-review ultra`, Claude Code bundles the repository state and uploads it to a cloud sandbox. The upload follows the rules for uploading a local repository to a cloud session. Those rules cover the size limits, the checkout requirements, and the handling of uncommitted changes in files named like credentials or keys, for example `.env` and `*.tfvars` files.

For a pull request review, such as `/code-review ultra 1234`, Claude Code uploads nothing from your machine, because the sandbox clones the pull request from `github.com`. Ultrareview is a research preview.